`allowedWorkspaceFolders` is a Claude Desktop policy that an organization can set, and it has an effect on the Claude Code sandbox. When the policy is set, Claude Desktop turns on `sandbox.filesystem.allowManagedReadPathsOnly` in the settings it passes to Claude Code. That key makes Claude Code honor only the `allowRead` entries (paths re-opened for reading by sandboxed commands) from managed settings.